# Decision guide: connector, skill, and format for a finance task in Claude

Claude can turn a finance team's own numbers into variance commentary, board updates, or budget summaries, follow templates and rules kept in a project, hand over drafts that a reviewer edits or comments on, and repeat jobs such as a flash report after close or a weekly cash summary as a skill or on a schedule. Three choices shape a given task.

**Where does the data live?** A connector links Claude to a tool you already use.

| You need | Connect |
|---|---|
| GL detail, balances, budget lines for close and variance questions | NetSuite |
| Spend data to look closer at a variance | Ramp |
| Workbooks, templates, past commentary in SharePoint or OneDrive | Microsoft 365 |
| Actuals and budget tables, when finance reports from a data warehouse | Snowflake |

If your books are in QuickBooks, Xero, or another system, browse all finance connectors.

**What kind of analysis is it?** The Finance plugin includes skills, written procedures for single tasks, that you run by name.

- Use `/variance-analysis` to break a variance into its drivers, with narrative explanations and waterfall analysis.
- Use `/reconciliation` to compare GL balances against subledgers, bank statements, or third-party data.

**How will people use the result?**

- Ask for a doc if a reviewer such as your controller will read the explanation closely and edit it.
- Ask for slides if you are presenting the numbers.
- Ask for a dashboard if the team checks the numbers throughout the close.

A request written for a doc switches format when you rewrite the sentence that asks for the doc. A dashboard needs one more edit: name your ledger as the source instead of the export.